**Keyboard shortcut for the side panel in the Managed Agents session viewer? I closed it and can't get it back.**

Press `d`. That key toggles the **Inspector**, the side panel of the Claude Managed Agents session viewer in the Console, so the same key shows it and hides it. You reach the viewer from the Console sidebar under **Managed Agents**, then **Sessions**, and it is limited to Developers and Admins.

Once open, the Inspector has five tabs: **Session**, **Events**, **Tools**, **Resources** and **Threads**. Roughly, they cover session details and cost, raw events, tool call statistics, mounted files and skills, and per-thread status.